An engineer browsing a cloned repository before a team demo opens a file describing a pipeline bug that let a bad build go wide, and wonders whether she has found a record of a real outage at Anthropic. She has not. The file is `test-fixtures/corpus/postmortems/PM-INC-2037.md` in the anthropics/oncall-kit GitHub repository, a reference kit for putting Claude in a team's incident channel. It is a test fixture, meaning sample data, and its heading says so:

```markdown
# Postmortem: INC-2037 canary skipped (FICTIONAL)
```

A postmortem is a write-up of an incident after it ends. This one has only two lines of body text: the bug skipped the canary, the gate was fixed, a canary-required check was added, Kai owned it and release-eng reviewed. The incident and the people in it are made up, so she should present INC-2037 as sample data, never as a real event.